**Q: How's AI Fluency for pK-12 Train the Trainer organized? Lesson count?**

The Claude Academy course has four lessons in two parts. Welcome is a single lesson about moving from learner to trainer: it covers what it means to facilitate AI fluency for your colleagues and how the course prepares you to lead the workshop. The second part, pK-12 Train the Trainer Kit, has 3 lessons. It covers how to use the kit, the slide deck with its facilitator guide, and the learner workbook, which contains grade-band exercises.